**Getting an error when I pass `response.content` to `json.loads` in my Claude moderation script (Python SDK). What am I missing?**

`response.content` holds content blocks, while `json.loads` needs the string inside one of them. Anthropic's moderation examples find the first block whose `type` is `"text"` and parse its `text` attribute:

```python
import json

text_block = next(block for block in response.content if block.type == "text")
assessment = json.loads(text_block.text)
```

After those two lines, `assessment` holds Claude's verdict, so you can read keys such as `assessment["violation"]`. The examples pair this parsing with a prompt that tells Claude to respond with ONLY a JSON object and to include no markdown formatting or code fences, so check that your prompt says the same.